`autoAllowBashIfSandboxed` is the setting that reverses a change made in Claude Desktop v5.11492.5 (2026-11-13). That release changed sandboxed shell commands in Code sessions on macOS and Linux: most of them began to ask first in the Manual and Accept edits permission modes, and Auto mode began to check many of them. As a result, a routine could stop at a prompt. To undo the change, put the key in the `sandbox` block of `~/.claude/settings.json`, creating it if needed:

```json
{
  "sandbox": {
    "autoAllowBashIfSandboxed": true
  }
}
```